An invoice-extraction pipeline requires Claude to invoke a "save fields" tool on every document, so the output always lands in the same structure. Its maintainer enabled reasoning to help with messy scans, yet the logs show a tool call as the first item in each response and no reasoning before it.

Nothing is broken. The pipeline uses adaptive thinking, set with `thinking` as `{"type": "adaptive"}`, where Claude normally decides for each request whether to think. The `tool_choice` parameter changes that when it forces a tool call: the response starts with the call and has no thinking. A request that needs reasoning ahead of the call therefore can't be one that forces it.

A second warning matters when the pipeline switches models in the Messages API. Some models reject forced tool use, so the maintainer should confirm that the target model accepts it.